**The P/E Currency Rule**

The P/E Currency Rule in `earnings-preview-single`, an S&P Global plugin skill in anthropics/financial-services, sets how LTM (Last Twelve Months) price-to-earnings ratios are computed. Each company's ratio uses its own most recent 4 reported quarters from `peer-eps.csv`, not one fixed calendar window applied to all. Claude checks the latest reported period per company. A peer that has already reported Q4 2025 includes that quarter in its LTM EPS even if the subject has reported only through Q3 2025. The appendix notes which 4 quarters fed each P/E.